You can shift one workload now and the others later when you replace an existing Anthropic organization, and that organization keeps its current billing in the meantime. A gradual cutover works because the old and new organizations are independent and can handle traffic side by side. Two checks belong ahead of moving production traffic: whether the features in your code are supported, and what rate limits apply. Both checks concern the destination, Claude Models on Google Cloud (Anthropic managed).